**Which Claude models actually care if I change earlier turns?**

The ones with preserved thinking, a Claude API check that ties each `thinking` block to the conversation that produced it. Today that list is Claude Fable 5.2, Claude Mythos 5.2, Claude Fable 5.1, Claude Mythos 5.1, Opus 5.5 and later, Sonnet 5.5 and later, and Claude Haiku 5.5. If your harness (the code that builds requests and replays the conversation) targets any of them, keep the conversation append-only: add new content at the end and leave everything already sent unchanged. Rewriting earlier turns on these models either loses the reasoning after the edit point or fails the request.